During a heated thread about lesson design, a curriculum coordinator sees one commenter mock another and then threaten to post that person's home address. She wants to know whether the project's rules forbid this. The thread is in anthropics/k12-teacher-skills, Anthropic's GitHub repository of agent skills for Claude for Teachers.

Both acts fall under what the repository's Code of Conduct calls unacceptable behavior. Its list names harassment, intimidation or discrimination in any form; trolling, insulting or derogatory comments, and personal or political attacks; public or private harassment; publishing others' private information without explicit permission; and "other conduct that could reasonably be considered inappropriate in a professional setting." The mockery is an insulting comment, the threat is intimidation, and posting the address without explicit permission would be publishing private information. Moving the hostility into private messages would change nothing, since anthropics/k12-teacher-skills also bars private harassment.